**`--load-concurrency 20 --load-duration 30` in the MCP Inspector CLI**

Adding `--load --load-concurrency 20 --load-duration 30` to a `tools/call` command in the MCP Inspector CLI load-tests the tool with 20 calls in flight for 30 seconds. In this command, the tool is `search` and its argument is `query=mcp`:

```bash
mcp-inspector --cli <server> --method tools/call --tool-name search \
  --tool-arg query=mcp --load --load-concurrency 20 --load-duration 30
```

The CLI connects, runs the test and disconnects. After 30 seconds no new calls start, while those already in flight still finish.